The agent at a sawmill used to only view and click through the cutting-plan software. The developer then added a method for holding a key down, and now the program fails at startup, before any request reaches Claude.

That failure is a configuration error from the constructor of `BetaAbstractComputerToolset20260801`, the beta computer toolset class in the Claude Python and TypeScript SDKs. Every tool a driver implements is on by default, and three keyboard tools carry a condition: `type`, `key` and `hold_key`. Implementing any of them requires either a `confirm` callable, which approves or refuses calls, or turning those tools off through `configs`. A class that overrides `execute` counts as implementing all three.

```python
desktop = MillDesktop(
    display,
    confirm=lambda context: ask_user(f'Allow the "{context.member}" tool?'),
)
```

Here `MillDesktop` is the Python subclass, `display` wraps the desktop, and `ask_user` is the developer's function that asks a person.